Buy usage credits is Step 3 of setup for Claude Tag, the Team and Enterprise product that puts Claude in Slack channels. On this screen you type an amount, which must be $5 or more, and confirm the total. Pressing `Buy now` charges your saved card. The credits load the organization's usage balance, which Claude Tag's channel messages and tool actions draw from.